At a logistics company, several internal services share one login system. Ines maintains a Model Context Protocol (MCP) server for shipment lookups over HTTP, and she notices that a token meant for the billing service also gets in. Her code only checks that the token came from the company's login system.

The MCP authorization specification (version 2026-07-28) asks for more. A protected MCP server acts as an OAuth 2.1 resource server, the party that answers requests carrying access tokens. It MUST validate those tokens as OAuth 2.1 Section 5.2 describes. It MUST also confirm that each token was issued specifically for it as the intended audience, following RFC 8707 Section 2.

When validation fails, the server MUST apply the error handling of OAuth 2.1 Section 5.3. A token that is invalid or expired MUST receive an HTTP 401 response. Ines adds the audience check, and the billing token now fails validation.